A webhook that never fires, a failed call marked completed, and an error buried in a debugger are three silent failures that Michael Carpenter of Twilio cited to Anthropic. The webhook is misconfigured yet raises no error. The call looks successful since its parent call completed while the child call went unanswered. The buried error comes from a recording callback with a relative URL and is logged where nobody checks. Carpenter said such quiet failures, together with thousands of parameters across dozens of products, explain the difficulty of building production applications on Twilio.